**Can a Claude Code mod take typed text from the user inside its pane, maybe several lines of it?**

It can, with the `Input` element. `Input` is a text field that calls your `onSubmit` callback with the text when the user presses Enter:

```javascript
Input({
  key: 'new-note',
  label: 'Note',
  placeholder: 'Type a note and press Enter',
  value: '',
  submitLabel: 'add',
  onSubmit: addNote,
})
```

The terminal draws this as `Note: Type a note and press Enter`. For a field that holds several lines, set `rows` to 2 or more. When the user should choose from a dropdown instead, use `Select`. Unlike `Text` or `Button`, these two aren't available everywhere: `Input` and `Select` work in the terminal, the Desktop app, and VS Code.